Tools that a team has connected in a channel can be used by Claude as well as it works there. This is part of how Claude Tag operates: it takes part in the channel under an account of its own, and the tools connected in that channel are available to it. Claude Tag is the product through which a team works with Claude in channels and threads.